The operations head of a third-party claims administrator would like to try AI on one task, the moment a customer first reports an accident, before committing to anything larger. DXC Technology has a name for that kind of tool: a Smart App. At DXC, Smart Apps are purpose-built agents for single insurance jobs. Anthropic's customer story about DXC gives first notice of loss, when an accident is reported, as an example, along with reserving, which means setting money aside for a claim. Smart Apps form one layer of Assure, DXC's orchestration platform, and Claude runs inside every layer of it. Because each app covers a single job, clients can start small, prove value, and then scale.